**An `index.lock` error on `git commit` in a sandboxed worktree**

If `git commit` fails with an `index.lock` error during a Claude Code session with the sandbox on, check where you launched `claude`. Starting it from a subdirectory of a worktree (a separate checkout of the same repository) causes this failure by default, while a session at the worktree's root can commit. Using the flag puts you at the root:

```bash
claude --worktree feature-auth
```

Git commands issued in any worktree write to the main repository's `.git` directory, which the worktree shares with the main checkout.